**Q: Fusion is declared in the Claude for Manufacturing plugin's `.mcp.json`, and I've told Claude it's set up. That should be enough for it to count as live, shouldn't it?**

It isn't enough. The plugin's `known-systems.md` reference rules out both of those signals: a connector is not live because it is declared in `.mcp.json`, and it is not live because the customer says it is set up.

The test is whether the connector's tools are present in the session and return for this account. Claude is told to report a connector as live only when that holds. For Autodesk Fusion, the only one of the four supported connectors declared in `.mcp.json`, the Fusion MCP Server runs locally and needs the desktop app open with a document, so check those conditions.